A request for quote may list several parts due on different dates, or state a quantity as a range or a set of price breaks. The handling keeps that detail. Several parts become several line items with per-line dates inside a single inquiry. Ranges and price breaks are recorded as the customer structured them, under the rule "Never average." Both instructions to Claude appear among the edge cases of `customer-inquiry-intake`, a skill in Anthropic's Claude for Manufacturing plugin.